`client.beta().vaults()` manages Managed Agents vaults in the Anthropic Rust SDK's beta API. `create(VaultCreateParams)` calls `POST /v1/vaults` and `list(VaultListParams)` calls `GET /v1/vaults`. The methods `retrieve`, `update` and `delete` use GET, POST and DELETE on `/v1/vaults/{vault_id}`, and `archive` calls `POST /v1/vaults/{vault_id}/archive`. Awaiting `list` returns `Page<BetaManagedAgentsVault>`, awaiting `delete` returns `BetaManagedAgentsDeletedVault`, and the remaining four return `BetaManagedAgentsVault`.

```rust
client.beta().vaults().create(create_params).await // VaultCreateParams
client.beta().vaults().list(list_params).await     // VaultListParams
client.beta().vaults().delete(delete_params).await // VaultDeleteParams
```